**Q: Parsing Claude API streams. A text delta event just needs `type` and `text`, right?**

No, those two sit one level down. According to a reference answer in Anthropic's Claude Cookbook guide on retrieval augmented generation (RAG), published July 2, 2024, the two required top-level fields of a text delta event in Claude API streaming are `index` and `delta`. The `type` and `text` values are nested inside `delta`. Showing only those fields, the nesting looks like this:

```json
{"index": 0, "delta": {"type": "text_delta", "text": "Hello"}}
```

Claude 3 Haiku made the same mistake in the guide's recorded evaluation: it named `type` and `text` as the required fields. The Claude 3.5 Sonnet judge marked that answer incorrect because it left out `index` and promoted nested values to the top level.